Reproducing the recorded run's corpus of 8 filings (2.8 MB of text) by hand takes a few commands. The SEC asks for a contact, so a name and email go into `EDGAR_USER_AGENT` before the filings are fetched, and JupyterLab then opens the notebook:

```bash
pip install -r requirements.txt
export EDGAR_USER_AGENT="your-name your-email"
python3 fetch_data_room.py --tier=core
jupyter lab distill_documents_into_knowledge_wiki.ipynb
```

A quicker option hands the setup to Claude, started from the `managed-agents/knowledge-wiki` folder:

```bash
claude "walk me through setting up the knowledge-wiki quickstart"
```

Either route sets up the knowledge-wiki quickstart from the anthropics/claude-quickstarts repository.